For company formation (Gründung), the Legistry connector lets Claude prepare notary matters (Notar-Vorgänge), opening balance sheets (Eröffnungsbilanzen) and entries in the Transparenzregister, the transparency register. Its Claude marketplace listing, aimed at German GmbH and UG companies, includes the tools `create_notar_vorgang`, `create_eroeffnungsbilanz` and `create_transparenzregistereintrag`. As with every change made through the connector, Claude asks the user for permission first.